Neither prompt cache TTL (time-to-live) on the Claude API, 5-minute or 1-hour, helps directly when requests sharing a prefix start more than an hour apart. An entry written under either setting expires before the next request begins. A developer has two options for such traffic: re-warm the cache on a schedule, which is known as pre-warming, or accept the cold miss when the next request arrives.